**Where an encoded PDF goes in a Claude API message**

Once a PDF has been base64-encoded into a string, that string needs a place in the message sent to Claude. It goes in the `data` field of a `source` object, beside `"type": "base64"` for the encoding and `"media_type": "application/pdf"` for the format. Wrapping that object with `"type": "document"` produces the document content block. Note that `type` appears twice, once for the block and once for its source. Here is the block in Python, with the encoded string named `file_bytes`:

```python
{"type": "document", "source": {"type": "base64", "media_type": "application/pdf", "data": file_bytes}}
```